**Kept write grants in Anthropic Sandbox Runtime (srt) on Windows**

Kept write grants are the write permissions on `allowWrite` roots (the paths in `filesystem.allowWrite`) that Anthropic Sandbox Runtime (srt) leaves in place between sessions in its alpha Windows support. A root receives its grant the first time it is used. From then on `initialize()` reads a single access list per root, and `reset()` does not take the grant away. The reason is cost: granting a directory writes an access entry that Windows copies onto every file beneath it, which takes time proportional to the size of the tree, and undoing it takes as long again.